`policy-drafting` is a skill in the employment-legal plugin of Anthropic's GitHub repository anthropics/claude-for-legal, invoked as `/policy-drafting`. It drafts an employment policy and adds state supplements where the law differs across the company's jurisdictional footprint, meaning the states and countries where the company has employees. Its argument is a policy topic, such as 'remote work', 'parental leave' or 'PTO'. The skill is meant to be used when someone says "draft a [topic] policy", "we need a policy on" or "update our [topic] policy", or names a policy gap.